An optional "context" argument in a signature library tempts a developer at a solar-panel monitoring company, who fills it with the log's name. Verification of the second signature on each signed statement then fails.

The argument must be empty. In the Access Transparency transparency log (beta, Compliance API), a key whose `algorithm` is `ml_dsa_65` signs checkpoints with ML-DSA-65, defined in FIPS 204, over the note body with an empty context string. The note body is every byte before the checkpoint's blank line, including its trailing newline. Checkpoints served from February 5, 2027, carry this signature in addition to the ECDSA one.

Extracting the key from `verifier_key` takes care too. Its base64 part decodes to three pieces in order: the byte `0xff`, the text `axt.anthropic.com/ml-dsa-65`, and the DER-encoded public key. Both leading pieces form the type identifier. A verifier without ML-DSA-65 support skips this key.